**Q: I saw Benchling in the connector table for the Bio-Research plugin. Is that connection set up already?**

Not yet. Benchling is listed under the Lab platform category of the Bio-Research plugin in Anthropic's anthropics/knowledge-work-plugins repository, but it carries an asterisk. The footnote in the plugin's CONNECTORS.md reads "Placeholder — MCP URL not yet configured", which means that the address of Benchling's MCP server has not been filled in. It is the only server in the table marked this way. The table also names no other options for the category. Plugin files refer to the category as `~~lab platform`, which stands for whichever lab platform tool the user connects.